One shared helper function in a language-learning platform attaches the same fixed reasoning allowance to every Claude API call. It works for the exercises routed to Claude Haiku 4.5 and Claude Opus 4.6, yet calls to Claude Opus 4.8 come back with a 400 error.

That allowance is `budget_tokens`, part of extended thinking (`thinking: {type: "enabled", budget_tokens: N}`), and its status depends on the model:

* Claude 4.7 and later models, including Claude Opus 4.8, return a 400 error for it. They need adaptive thinking, `thinking: {type: "adaptive"}`.
* Claude Opus 4.6, Claude Sonnet 4.6 and Claude Mythos Preview accept it, but extended thinking is deprecated on the Claude 4.6 models.
* Claude 4.5 and earlier models, including Claude Haiku 4.5, support no other kind of thinking.

The helper should therefore branch by model, keeping the budget for Claude Haiku 4.5 and dropping it for Claude Opus 4.8.